**Q: Sometimes Claude Code shows file diffs after Bash commands and sometimes it doesn't. How do I get them consistently?**

The difference is the permission mode. `bashEditDiffEnabled` is unset by default, and in that state Claude Code records changed files in auto mode and `bypassPermissions` mode, when it directs Claude to edit files through Bash. To record changes in every permission mode, set the key to `true` in `~/.claude/settings.json`:

```json
{
  "bashEditDiffEnabled": true
}
```

The setting requires Claude Code v2.1.269 or later and covers files in a Git repository. If results still vary between sessions, check for the `CLAUDE_CODE_BASH_EDIT_DIFF` environment variable, which takes precedence over the key for one session.